**Native file-path flags in the `ant` CLI**

A native file-path flag is one whose value is, by definition, a location on disk. In Anthropic's `ant` CLI for the Claude API, such flags accept a bare path, with no `@` in front. `--file` on `ant files upload` is one of them:

```sh
ant files upload --file ./scan.pdf
```

The `@` prefix belongs to a separate mechanism, the `@file` reference, which inlines a file's contents into a string in a stdin body or a structured flag value.